**Keeping the price cap active for rates and fares (commerce-agents)**

A business whose prices are stored as nightly rates or fares, rather than in a field named for price, can end up with the price cap going unchecked in Anthropic's commerce-agents merchant agent. The cap is only applied to such a field once its name is registered. To make sure the check runs, the deployment lists that field name under `price_bearing_fields` on the merchant config.